`Not logged in · Run /status for details` is one of three Claude Code messages that share a fix. The other two are `Run /status for details · API Error` and `no usable credential — see detail`. For any of them, run `/status` before `/login`. The order matters because logging in to another account with `/login` replaces your Enterprise Admin Console sign-in.